Two builds of a ski-resort trail recommender sit side by side in a test harness. One calls Claude Opus 5, the other calls Claude Opus 5.5, and the C# request code is otherwise identical. The developer assumes the comparison is fair because neither build says anything about how hard Claude should think.

That assumption fails, because the default of `OutputConfig.Effort` differs by model. Effort is the setting in the Anthropic C# SDK that controls thinking depth, and when it is left unset these values apply:

| Model | Default effort |
|---|---|
| Claude Opus 5 | `high` |
| Claude Opus 5.5 | `medium` |
| Claude Opus 5.6 | `medium` |
| Claude Sonnet 5.6 | `medium` |

The Opus 5 build is therefore running at `high` while the Opus 5.5 build runs at `medium`. To compare the two at one level, the developer sets `OutputConfig.Effort` to the same value in both requests.